A bad version pin must stop the claude-agent-sdk-python build before a single subprocess starts, according to the repository's verify skill. The pin is the CLI version kept in `_cli_version.py`, and the broken states to try in the sandbox are a moving tag, single quotes, garbage content and a deleted file. The command that exercises this check is `build_wheel.py --skip-sdist`, which reads the pin first and afterwards chains into `download_cli.py`.